# Questions and answers: when Claude's enterprise search and Microsoft 365 connector fit a task

These answers describe two Claude features as Anthropic announced them on October 16, 2025: the Microsoft 365 connector, which links Claude to SharePoint, OneDrive, Outlook and Teams, and enterprise search, which is delivered through a shared company project.

**Which jobs does Anthropic single out for enterprise search?**
It names three where the feature is particularly valuable: bringing new team members on board, answering strategic questions (its example is analyzing patterns in customer feedback), and quickly finding the right internal experts to consult on any topic.

**Are answers limited to the asker's own files?**
No. Claude can search the company's connected data sources in one place, so an answer draws on what the organization collectively knows. Anthropic's illustration is a question about remote work policy, answered in a single detailed report that combines SharePoint HR documents, Outlook email discussions and team guidelines from various sources.

**Can Claude find out what a team decided?**
Through the Microsoft 365 connector, Claude can search Microsoft Teams chats, channel discussions and meeting summaries. That search serves to surface decisions, follow project updates and understand what the team has been talking about.

**What benefit does Anthropic claim for the connector?**
Anthropic says that access to documents, communications and calendar gives Claude the context to be a more effective collaborator, helping users work through complex problems, reach informed decisions and act faster.

**Could teams use enterprise search immediately?**
Not before admin setup. As of October 16, 2025, it was enabled for all Team and Enterprise organizations, but admins have to customize the project and curate data sources for their organization before teams can use it.